**Where `experimental-claude-tag-2026-10-21` goes**

The values `2026-10-21` and `experimental-claude-tag-2026-10-21` appear in the example call to `GET /v1/organizations/claude_tag/slack_channels/{id}`, the Claude API's beta Get Slack Channel endpoint for Claude Tag. The plain date is a string sent in the `anthropic-version` header. The longer value travels in `anthropic-beta`, a header typed as an array of AnthropicBeta values. The endpoint lists both of these headers as optional.